Omar's nightly job uploads instruction folders to Claude, and one morning the log shows only "HTTP 400". The status alone does not tell him what went wrong, since several causes share it.

The Claude API's Create Skill endpoint (`POST /v1/skills`, in beta) puts its specific error code in the response body, at `error.details.error_code`. Five codes come with HTTP status 400:

- `claude_code_key_creator_not_member`
- `cmek_key_disabled`
- `cmek_key_network_blocked`
- `organization_on_hold`
- `storage_quota_exceeded`

A sixth, `cmek_context_unavailable`, comes with HTTP status 503. Omar changes the job to parse the body and log `error.details.error_code` next to the status, so the next failure names its cause. He also keeps a fallback branch, because the endpoint can return the API's general HTTP errors as well as these six codes.